# Operator Runbook: A Session From Creation to Cleanup

This runbook covers the `client.beta.sessions` calls in the Anthropic TypeScript SDK for Claude Managed Agents. A session runs an existing agent inside an environment, so have both IDs ready. Agents are persistent: create one during setup and reuse its ID.

**Step 1. Start the session.** Supply `environment_id` and one of two agent references.

```typescript
// By ID alone
const session = await client.beta.sessions.create({
  agent: agent.id,
  environment_id: environment.id,
  async_tools: { type: "enabled" },
});

// By ID and version
const versioned = await client.beta.sessions.create({
  agent: { type: "agent", id: agent.id, version: agent.version },
  environment_id: environment.id,
  async_tools: { type: "enabled" },
});
```

The object form is the one to use when the call should name the agent's version.

**Step 2. Survey what exists.** No arguments are required for a listing.

```typescript
const sessions = await client.beta.sessions.list();
```

**Step 3. Inspect one session.** Pass its ID to `retrieve`. The returned object exposes `status` and `usage`.

```typescript
const current = await client.beta.sessions.retrieve("sesn_011CZxAbc123Def456");
console.log(current.status, current.usage);
```

**Step 4. Archive or delete.** These are two distinct methods, and the session ID is the argument to each.

```typescript
await client.beta.sessions.archive("sesn_011CZxAbc123Def456");
```

```typescript
await client.beta.sessions.delete("sesn_011CZxAbc123Def456");
```

If a background loop is still sending events with `sessions.events.send`, an archived session is one case where the send is refused and a retry cannot change the answer, so the loop should drop that event.

| Task | Method | Argument |
|---|---|---|
| Check status and usage | `retrieve` | session ID |
| List sessions | `list` | none needed |
| Archive | `archive` | session ID |
| Delete | `delete` | session ID |